**Getting schema-validated JSON from an agent instead of free text**

A developer sometimes needs an agent's answer in a fixed shape, with known fields, and not as paragraphs. The way to get that is to define a schema for the answer and have the model's response checked against it. In the Claude Agent SDK this capability is called structured outputs. The developer supplies the schema, the model replies in JSON, and validation confirms that the reply fits the definition.